**Haiku 5.5 on Microsoft Foundry: available? And does the model ID differ from the Claude API one?**

It's available, and the ID is identical. Claude Haiku 5.5 is offered on both the Claude API and Microsoft Foundry, and both platforms identify it as `claude-haiku-5-5`.

Those are two of the model's seven supported platforms. The remaining five are Amazon Bedrock, Amazon Bedrock (bedrock-runtime), Claude Platform on AWS, Claude Models on Google Cloud (Google managed), and Claude Models on Google Cloud (Anthropic managed). Of all seven, only the two Amazon Bedrock options use a different ID string, so a model name stored for the Claude API needs no change for Microsoft Foundry.